# How to find driver genes and map uncertainty after training veloVI

These steps follow the veloVI reference of the scvi-tools skill in Anthropic's bio-research plugin. veloVI is a deep learning method for RNA velocity, which estimates the future state of cells from spliced and unspliced RNA counts. The steps assume a trained model `vae`, created with `scvi.model.VELOVI(adata)`, velocities stored in `adata.layers["veloVI_velocity"]`, and the imports `scvelo as scv` and `scanpy as sc`.

**1. Rank the genes that drive velocity.** Group the cells by `cell_type`, point `vkey` at the veloVI layer, and pull the top genes per cluster into a data frame.

```python
scv.tl.rank_velocity_genes(
    adata,
    vkey="veloVI_velocity",
    groupby="cell_type"
)

df = scv.get_df(adata, "rank_velocity_genes/names")
print(df.head(10))
```

**2. Ask the model for velocity with uncertainty.** The reference states that veloVI provides uncertainty estimates, and it obtains a mean and a standard deviation from 100 samples.

```python
velocity_mean, velocity_std = vae.get_velocity(
    n_samples=100,
    return_mean=True,
    return_numpy=True
)
```

**3. Store the uncertainty and plot it.** Keep the full standard deviation as a layer, average it to one value per cell, and color a UMAP by that value.

```python
adata.layers["velocity_uncertainty"] = velocity_std
adata.obs["mean_velocity_uncertainty"] = velocity_std.mean(axis=1)
sc.pl.umap(adata, color="mean_velocity_uncertainty")
```

**4. Check that the signal is good.** The reference names three marks of a good velocity signal. Streamlines follow the expected differentiation, latent time (pseudotime from velocity) correlates with known biology, and phase portraits of individual genes show clear dynamics.